**Migration note: a Claude API script whose prompt file stopped loading under ES modules**

Suppose a TypeScript tool keeps its system prompt in `reviewer.txt`, next to the script, and locates it with `path.join(__dirname, "reviewer.txt")`. Once the file is an ES module (ESM), the program stops at runtime with `ReferenceError: __dirname is not defined`. ES modules define neither `__dirname` nor `__filename`, so that expression should never be written in an ESM `.ts` file.

Two replacements exist, and they resolve against different directories. A bare relative path, as in `fs.readFileSync("./reviewer.txt")`, is read relative to the current working directory. A path relative to the script itself needs the directory derived from `import.meta.url`. Because the prompt lives beside the script, the second one fits:

```typescript
import Anthropic from "@anthropic-ai/sdk";
import fs from "fs";
import path from "path";
import { fileURLToPath } from "url";

const here = path.dirname(fileURLToPath(import.meta.url));
const reviewerPrompt = fs.readFileSync(path.join(here, "reviewer.txt")).toString();

const client = new Anthropic();

const response = await client.messages.create({
  model: "claude-opus-5-6",
  max_tokens: 16000,
  system: reviewerPrompt,
  messages: [{ role: "user", content: "Review this function: const add = (a, b) => a - b;" }],
});
```

The SDK used here is the npm package `@anthropic-ai/sdk`, installed by running `npm install @anthropic-ai/sdk`.

The loaded text is passed as `system`, a top-level parameter that sits beside `model` and `messages`. It accepts a plain string, as above. It also accepts an array of text blocks, a shape that leaves room to mark a block for prompt caching:

```typescript
system: [
  { type: "text", text: reviewerPrompt, cache_control: { type: "ephemeral" } },
],
```